Part 1 of the corporate-legal cold-start interview, in Anthropic's anthropics/claude-for-legal repository, is the company profile. It takes 2 minutes and always runs, whichever modules are active. It opens by asking whether the user has a delegation-of-authority policy, a board-approved authority matrix or a prior corporate-governance memo. If the user shares one, the skill tells Claude to extract company identity, legal-team size and escalation/authority structure, confirm what it found, and skip the corresponding detailed questions.